The cloud identity of Claude Code's self-hosted Agent Proxy, the AWS or Google Cloud identity that the proxy uses from a secrets file entry, has a compute limit. Don't grant it rights to change VMs, read disks, or deploy or run code in any account or project that hosts the proxy, a runner, or the orchestrator. The same restriction covers an account or project that has the proxy's cloud identity or its secrets. Apply the limit before adding the entry.